**Installation preference and plugin visibility**

A plugin's installation preference decides whether members of a Claude Team or Enterprise organization can see it. With the preference at "Not available," members won't see the plugin. Cowork and Skills must also both be enabled for the organization, so confirm those two settings when a plugin is missing. Updates aren't instant: they reach each member at the next session or plugin refresh, and Claude Code users get them the next time they start Claude Code.